# Timeline: From Marketing Questions to the Calibration Table in product-legal Setup

The cold-start-interview skill, which sets up the product-legal plugin in Anthropic's claude-for-legal repository, gives each part of its interview a time allotment. Part 2, on the review process, takes 3-4 minutes. What follows it runs in this order.

**Part 3, marketing and claims (1-2 minutes).** Claude asks who reviews marketing copy: product counsel or a separate marketing legal function. It asks whether comparative claims like "faster than X" are allowed, discouraged or banned, and whether claims need data before they ship. The last two answers determine how `/marketing-claims-review` flags copy.

**Part 4, seed documents (3-4 minutes), first step: gathering.** Claude asks to read ten recent launch reviews. These are counsel's own documents voicing a concern or an approval, and the skill rules out PRDs (product requirements documents). With Jira, Linear or Asana connected, Claude queries for tickets carrying legal review comments or a "legal review" status and pulls the last 10-15. Without a connected tracker, the user points to a folder or a few documents.

**Part 4, second step: extraction.** The skill lists four things to draw from the reviews:

1. The categories counsel actually checks, with or without a formal framework.
2. The risk calibration, meaning what was raised, blocked or waved through for each launch.
3. The output format (memo, ticket comment or checklist), along with length, tone and structure.
4. Common patterns, because an issue that appears across multiple launches is a systemic thing to note.

**Part 4, result.** Claude builds the risk calibration table, which the skill calls the key output. Its columns are Issue seen, How often, Typical call and Example, and the skill's illustrative sample has rows for new data collection, third-party integration, comparative marketing claims and children's data.